**Zoom's guides pass a `webviewId` in their Layers examples, but I suspect it's a leftover I can drop. Am I right?**

Probably, and the Layers API reference in the Zoom plugin from Anthropic's knowledge-work-plugins repository advises omitting it if in doubt. That reference flags a documentation inconsistency: the official Zoom guides show `webviewId` in `drawWebView` examples and `{ webviewId: "xxx" }` for `clearWebView`, while the TypeDoc definitions (v0.16.36) do not include it for `drawWebView` and show no parameters at all for `clearWebView()`. Since an app has only one webview, the reference says the parameter may be vestigial, and that the guide examples for clearing may be outdated. Clearing without it looks like this:

```javascript
await zoomSdk.clearWebView();
```